**Update Claude Desktop before restricting sign-in on centrally configured computers**

Versions of Claude Desktop older than v2.37337.0 stop honoring one kind of centrally delivered configuration as soon as the Claude Desktop policy contains `forceLoginOrgUUID`, the key that limits sign-in by claude.ai organization. Order the rollout accordingly: bring the computers up to v2.37337.0 or newer first, and deploy the key afterward. This sequence applies to organizations whose computers receive their Claude Desktop configuration from the Enterprise Admin Console.